A partner at a small investment firm has watched her associates try general-purpose AI tools on their spreadsheets. She wants to know whether anyone makes a tool for people whose main deliverable is the financial model itself.

Crunched is aimed at that audience. It is an AI Excel analyst built on Claude, and it serves management consulting, investment banking, private equity and investment firms. Anthropic's case study on Crunched describes it as purpose-built for the top 1% of Excel power users, for whom models are either the main deliverable or the backbone of every presentation. The case study contrasts this with generalist AI tools that are adding spreadsheet capabilities. Crunched combines Claude's foundation with proprietary solutions and with tailoring to each firm's modeling and data integration needs.